**My MCP client gets a refresh token from one Authorization Server and nothing from another, with the same authorization code flow. Is one of them broken?**

Not necessarily. Model Context Protocol proposal SEP-2207, created on 2026-02-04, observed that Authorization Servers can differ in how they issue refresh tokens while processing an authorization code grant. The variation shows up especially in two cases: the client has not specified `refresh_token` as a grant type, or it has not requested the `offline_access` scope, which is the OpenID Connect way to ask for a refresh token explicitly. Check those two things in your client first. Even with both in place, each server may still decide according to its own policies. The current MCP specification is the authority on requirements.